**Explaining the two layers to a new teammate**

"We have one key in our cloud, so what are these other keys?" asks a new hire on a team that makes a screenplay feedback tool with Claude.

The team uses customer-managed encryption keys (CMEK), which work by envelope encryption. There are two layers:

- **Data keys**, at Anthropic, encrypt and decrypt the stored data.
- **The customer's key**, in the customer's key management service (KMS), encrypts those data keys. This is called wrapping, and reversing it is unwrapping.

To write or read stored data, Anthropic asks the customer's KMS to wrap or unwrap a data key. The team's single key therefore doesn't encrypt a stored screenplay file directly. It protects the data keys, and the data keys protect the file.